A small company sells a note-taking product as an iPhone app and a Mac app, each with its own bundle ID. The founder wants Anthropic to recognize both as hers and charge their Claude usage to a single workspace.

She does this by creating an app integration, the Claude Console record that registers an app for App Attest. App Attest lets genuine installations call the Claude API without a shipped key.

1. Open the App integrations page at `platform.claude.com/keys/app-integrations` and click **Create app integration**.
2. Type a name.
3. Pick the workspace to bill from the **Workspace** dropdown menu.
4. Enter the Apple Developer Team ID and the bundle IDs.
5. Click **Create app integration**.

An integration takes one or more bundle IDs, up to 32, so her two apps fit in one.